**Path-based routing in the MCP tunnel proxy?**

*Coming from other reverse proxies, I'd like `/wiki` to go to one MCP server and `/tickets` to another under one hostname. Possible? And does the proxy rewrite my URLs?*

No on both counts. The proxy used by MCP tunnels on Claude Platform (research preview) looks at the hostname and nothing else when it matches a route. Two requests to the same hostname go to the same upstream MCP server, whatever their paths are.

The path and the query string pass through to that server exactly as they arrived. To reach two different servers, give each one its own subdomain or full hostname as a key in the proxy's `routes` map, for example `wiki` and `tickets` with `tunnel_domain` set.